**Relative risk between two portfolios in Claude for Financial Advisors: the platform's tracking error, not one volatility minus the other. Correct?**

Correct. In Anthropic's Claude for Financial Advisors plugin, the platform-analytics rules define a portfolio's risk relative to another as the active risk that the connected platform reports for the pair. Tracking error is the example the rules give of such a figure. Subtracting two volatilities is ruled out in plain words: "never two volatilities subtracted." This follows the broader instruction in the same rules that Claude quote what the platform returns instead of recomputing it, so the number reported for the pair is the platform's own.